**Q: Is there a GKE version deadline for Claude Managed Agents sandboxes? I heard an API is going away.**

Yes. The sandboxes are managed through the Agent Sandbox API, and GKE 1.37.2-gke.1325000 removes its `v1alpha1` version. Every `cma-sandboxes` Helm release on the cluster has to move to `v1beta1` before the cluster reaches that version.

GKE 1.35 serves `v1alpha1` alone. From 1.36.3-gke.1767000, GKE serves both versions, and that is the window for migrating. To see what your cluster serves, run:

```sh
kubectl api-versions | grep agents.x-k8s.io
```

Release 0.1.0 of `cma-sandboxes` uses only `v1alpha1`, so it needs a newer release. A cluster already on 1.37.2-gke.1325000 or later needs recovery procedures in place of the ordinary migration steps.